# Support ticket: "Compose stack won't start with my handwritten .env"

**Reported.** "I'm trying self-hosted Claude Managed Agents with Docker Compose. I typed `.env` by hand with a database password and my Claude API key, and I pasted the same key into `CMA_SERVER__API_KEY`. The stack doesn't start."

**Reply.** Your file has no `CMA_PG_USER`. That variable names the PostgreSQL role, and the stack doesn't start without it. A complete `.env` sits beside `docker-compose.yml` and has five variables. When no `.env` exists yet, this command creates it:

```bash
(umask 077; set -C; cat > .env) <<EOF
CMA_PG_USER=cma_server
CMA_PG_PASSWORD=$(openssl rand -hex 32)
ANTHROPIC_API_KEY=sk-ant-...
CMA_SERVER__API_KEY=$(openssl rand -hex 32)
CMA_STORE__CREDENTIALS_ENCRYPTION_KEY=$(openssl rand -base64 32)
EOF
```

Anyone who has a `.env` from an earlier run keeps that file and skips the command.

The two API keys also do different jobs. `ANTHROPIC_API_KEY` takes a Claude API key created in the Claude Console, and the server uses it for model calls. Open the file in an editor and put that key where `sk-ant-...` stands. `CMA_SERVER__API_KEY` is the server API key, a separate generated value that your applications send to the self-hosted server.

You were also missing `CMA_STORE__CREDENTIALS_ENCRYPTION_KEY`, the key that encrypts the secrets the server stores. Watch the `openssl` flag on that line: it is `-base64 32`, whereas the database password and the server API key are both generated with `-hex 32`.

**Resolution.** The reporter completed all five variables and put the Claude API key only in `ANTHROPIC_API_KEY`.